**Q: Does the model matter for `--permission-mode auto` in claude-agent-sdk-python's GitHub Actions, or does the flag work with anything?**

The model matters. The CLAUDE.md file of anthropics/claude-agent-sdk-python says to use `claude-opus-4-6` or a newer model in workflow steps that pass `--permission-mode auto`. Its reason is that on a model older than `claude-opus-4-6`, Claude Code falls back to its default permission mode.

Auto permission mode is one of the repository's three protections for jobs that call Claude. In that mode, a tool call that needs permission and is not covered by the allowed tools runs only if Claude Code's safety review passes it. A step that has the flag but uses an older model ends up in the default mode instead.